The plugin-dev command-development skill, which covers Claude Code slash commands, uses progressive disclosure: its content is split into layers, and Claude loads the references and examples as needed based on the task. The first layer is SKILL.md (~2,470 words), with core concepts, common patterns and a plugin features overview. The second is the references (~13,500 words total), which hold detailed specifications. The third is the examples (~6,000 words total), made up of complete working commands.